Strangers write to a university library asking to borrow rare volumes, and some messages contain markup. The library's agent reads them while a slow catalog search runs through async tools on the Claude Messages API, where a call is answered with `status: "running"` and its result is sent later.

Before such third-party text goes into a tool result, the application's code should escape its angle brackets and add a note on its origin:

```python
def wrap_email(body):
    escaped = body.replace("<", "&lt;").replace(">", "&gt;")
    return "Body of an email from an outside sender:\n" + escaped
```

The returned text goes in the `tool_result` block that passes the email on. Escaping is skipped for text that Claude must see exactly, such as source code that it edits. Both steps lower the risk of prompt injection, and neither removes it completely.